# Troubleshooting: missing or fewer Fable limit resets

These entries cover the Fable limit resets from the Claude Fable 5.2 launch (November 9, 2026) on Max plans, Ultra plans, and premium seats on Team and legacy seat-based Enterprise plans. A reset restores usage spent on Fable models.

**No resets ever appeared.** Check the cutoff of November 9, 2026 at 10:00 am PT. Paid billing had to exist before then. For a Team or Enterprise seat, the organization needed billing in place and you needed to be a member by that time. A subscription that started in time but remains in a free trial gets its resets upon converting to paid. Self-serve Team trials already count as paid. HIPAA-ready Enterprise plans don't get resets.

**Someone else has more than I do.** The count, from one to three, follows subscription length, measured at launch from the first paid bill. On Team and Enterprise plans, the organization's first paid bill sets the clock, so premium seats within one organization all have the same number.

**I canceled once and expected to lose my history.** You don't. A gap, a pause, or a plan switch leaves the original start date in force.

**A reset I had is gone.** Canceling or downgrading before using a reset removes it. Resets may also be removed for fraud, abuse, or violating Anthropic's terms. Unused resets on these plans lapse on March 8, 2027 at 11:59 pm PT, and Settings > Usage shows that date beside them.

**Can I give one away or cash it in?** No. Resets aren't transferable and have no cash value.